SEP-2596 (created 2026-04-17) lists the edits made when a Model Context Protocol (MCP) feature is removed. The feature is deleted from `schema/draft/schema.ts`, where it appears there, and from the draft specification prose. The changelog for that revision gains an entry under the "Removed" heading, linking to the deprecation SEP and to the last Final revision that contained the feature. In the deprecated registry, the page listing Deprecated features, the feature's row moves to the Removed section and links to that changelog entry.